`resources[]` is the session field where a Claude Managed Agents (beta) memory store gets attached. A memory store is workspace-scoped memory that persists across sessions. The entry has the type `memory_store` and carries the store's ID in `memory_store_id`:

```json
{
  "resources": [
    {"type": "memory_store", "memory_store_id": "..."}
  ]
}
```

This entry is accepted at session-create time only, so a store can't be added to a session that already exists. An archived store can't be attached to a new session.